**Cost-plausibility screen: tie-break and record**

The cost-plausibility screen determines which Claude model tiers get a row in the model × effort grid of an eval-driven cost search. Two rules govern its conclusion. First, it is one-sided by design, so a tier in doubt stays in the grid. The lean exists because the staircase walk makes a wrong inclusion cheap, while a wrong exclusion is silent. Second, the verdict and the basis for it are recorded in the pre-registration, the plan fixed in advance that also states the quality floor.